**Token accounting when a thread request is turned away**

A usage tracker for an agent loop on the Claude Messages API can record zero tokens for a rejected message thread request (beta header `message-threads-2026-08-12`), and the loop need not worry that the rejected messages were appended to the server-held conversation. Both points hold because the check happens ahead of any model work. They apply to the 404 `thread_not_found` and to four 400s: `thread_unsupported_request`, `thread_continue_in_flight`, `thread_already_continued` and `thread_fingerprint_mismatch`.